**Plugin marketplaces page: adding Salesforce in the Enterprise Admin Console**

**Plugin marketplaces** is the part of the Enterprise Admin Console where an admin adds the Salesforce marketplace for Claude Desktop. The path is claude.ai → **Organization settings** → the **Plugins** page under **Desktop 3P**. There the admin clicks **Add** and picks **Salesforce** under **From partners**. In the entry that appears, **Ref** should read `claude-prod-ga` and **Installation** stays empty. Clicking **Save changes** completes the step.